**Starting a new bedrock-runtime integration, and tool search is a must-have. InvokeModel or Converse?**

Pick InvokeModel. On Amazon Bedrock's bedrock-runtime, Claude's tool search tool is available through the InvokeModel API and is not available through the Converse API. The feature, which lets Claude search a large tool catalog and load only the definitions it needs, has stable status on bedrock-runtime, subject to that restriction.

If part of your codebase already calls Claude through Converse, the requests that depend on tool search would have to go through InvokeModel. Model choice matters too: both tool search variants, regex and BM25, are available on Claude 4.5 and later models.